Hiro, an IT manager at a game studio, wants to try Claude's search of work mail and files with only the twelve-person production group before a wider rollout. The Microsoft 365 connector for Claude can be limited to chosen people through Microsoft Entra, which controls who in the tenant may authenticate to Microsoft 365 through Claude.

He proceeds as follows:

1. Open the Microsoft Entra admin center at entra.microsoft.com.
2. Navigate to the M365 MCP Server for Claude enterprise application.
3. In Properties, set "Assignment required?" to "Yes."
4. Under Users and groups, add the specific users or groups who should have access.
5. Repeat those steps for the M365 MCP Client for Claude enterprise application.

The last step matters. The connector has two components, and both need to be restricted to the same set of authorized people.